# Worked example: a ticket assistant built on the TypeScript Agent SDK

A support tool uses the Claude Agent SDK for TypeScript. Each prompt joins the operator's question with the text of a ticket, and the interface offers a next step after a reply.

```typescript
import { query } from "@anthropic-ai/claude-agent-sdk";

async function ask(question: string, ticketText: string) {
  for await (const message of query({
    prompt: `${question}\n\nTicket:\n${ticketText}`,
    options: {
      title: "Ticket triage",
      verbatimPrompts: true,
      promptSuggestions: true,
    },
  })) {
    console.log(message);
  }
}
```

**`verbatimPrompts: true`.** The ticket is content that the end user didn't type, which is the case this option is for. Every prompt is delivered as written, because the SDK marks each user message with `client_composed: true`. The option is off by default. It needs TypeScript Agent SDK v0.3.280 or later and Claude Code v2.1.248 or later, and the Claude Code version bundled with those SDK releases already qualifies. An app that wants this on only some turns should keep the option off and set `client_composed` on individual streamed messages.

**`promptSuggestions: true`.** After a turn, Claude Code emits a `prompt_suggestion` message with a predicted next user prompt. The interface must cope with its absence, since some turns produce none, for example while the account is close to or at its usage limit. The default is `false`.

**`title`.** "Ticket triage" becomes the session's display title. If the tool later reopens the session with `resume` or `continue`, the persisted title takes precedence over a new `title` value. Call `renameSession()` to change it.

**`thinking`.** The code omits this option, which takes a `ThinkingConfig` and controls Claude's thinking and reasoning behavior. Supported models therefore get the default, `{ type: 'adaptive' }`.